**Q: Fusion's library feeds are good enough to count as a geometry-derived estimate in quote-build, aren't they?**

A: They aren't. In the CAM path of the Claude for Manufacturing quote-build skill, each operation records a `cutting_data_basis` with one of three values. `plant_library` means the Plant context table or the named Fusion tool library. `estimator_entered` means the estimator typed the data in this run and it was recorded. `fusion_default` demotes the operation from rung 3 (geometry-derived) to rung 4 (first principles, the lowest rung of the hours ladder), with the label "library defaults, not plant data". A tool library the plant has named therefore counts as plant data, while the defaults do not. When applying the data, the skill sets the tool first and the feeds last, then reads them back.